**We signed our zero data retention terms outside the Verification Portal. Does that matter when we spin up new workspaces to split customer traffic?**

Yes. If your company signed zero data retention (ZDR) terms outside the Verification Portal, ask your Anthropic account team before you send any traffic through a new workspace.

There are also checks that apply however you signed. A new workspace on the Claude API, Claude Platform on AWS, or Claude Models on Google Cloud (Anthropic managed) doesn't copy settings from your other workspaces. Before using it, review its spend and rate limits. If you use US-only inference, review its data residency settings as well.